When a grant report comes due, Claude heads directly to the correct tools and produces a draft. Weeks earlier, the nonprofit's operations lead had asked Claude to learn where the organization keeps everything, and Claude had stored that map in memory. The grant report is the later task that Claude Academy uses to finish the example in "Claude for nonprofits in action: getting started."